**Why a conversation didn't return after restarting VS Code**

If you reload the window or restart VS Code and your Claude Code conversation is gone from view, consider where it was and how recently it was used. A 10-minute condition applies to the sidebar: within that time you must have sent a message, or Claude must have finished a response. Past that, open **Session history** and click the conversation to resume it. Conversations kept in an editor tab are restored together with the tab.